**Safety check versus "thread can't use its model": different cleanup for each?**

The effect on scripts is identical. With async tools in Claude Managed Agents (beta), neither of these counts as a stop:

- A `session.error` event that ends the turn because of a safety check by Anthropic
- An `exhausted` error (a `session.error` whose `retry_status` has the type `exhausted`) that occurs because the thread isn't allowed to run or to use its model

At both, the server ends the thread's scripts and closes their calls with results that have `is_error` set to `true`. Answering a closed call has no effect on it. In a self-hosted sandbox, though, a worker can still run a call that the server closed, so don't count on the close to prevent an action there.